**Authenticating a CLI, SDK or `curl` call from a Managed Agents sandbox**

An agent in Claude Managed Agents may run a command-line tool, use an SDK, or call `curl` through the `bash` tool against a service whose key comes from an environment variable. A vault, the Anthropic-managed credential store, can supply that key, provided the client puts it into the request headers or body unchanged. Verbatim sending matters because a placeholder stands in for the secret until egress. Outside self-hosted sandboxes, where support is not yet available, the credential type for this job is `environment_variable`.